**Under what circumstances does the Compliance API hold back a member's saved instructions?**

The user preferences endpoint (`GET /v1/compliance/organizations/{org_uuid}/user_preferences`, beta, Claude Enterprise only) withholds both `conversation_preferences` and `cowork_global_instructions` in three cases. Two involve a domain claim, which asks people to either move their personal account's data into an organization or start fresh without it. Withholding applies when the member:

- Chose to start fresh in a domain claim.
- Missed the deadline for responding to a domain claim.
- Started moving their personal account's data into an organization before September 1, 2026 (UTC). This counts with or without a domain claim, and even if the move didn't finish.

The organization involved in the claim or move can be any organization, including one outside your parent organization.